Decide who should reach the Claude API from Azure, and the claim for your Anthropic federation rule follows. To admit a single managed identity, match its object ID in `oid`, the default choice. To admit all workloads under a common app registration, match the caller's client ID in `azp`, which gives the same result as `oid` when the caller is a managed identity. For an extra tenant check on top of what the Microsoft Entra issuer URL already enforces, match `tid`.